`analyze_multiome` is the complete-pipeline function in the MultiVI reference of the scvi-tools skill, part of the bio-research plugin in anthropics/knowledge-work-plugins. It accepts RNA count data and ATAC peak data as two AnnData objects and runs a full multiome analysis with MultiVI, a deep generative model for RNA-seq and ATAC-seq measured in the same cells. Its signature and return line are:

```python
def analyze_multiome(
    adata_rna,
    adata_atac,
    batch_key=None,
    n_top_genes=4000,
    n_top_peaks=50000,
    n_latent=20,
    max_epochs=300
):
    ...
    return mdata, model
```

The caller receives the MuData object holding the joint representation together with the trained model.